A storage destination should be deleted, where possible, after you stop using its bucket for Enterprise Frontier Safeguards (EFS), Anthropic's beta Zero Data Retention offering for Claude that writes safety data to storage you own. If you can't delete the destination, talk to your Anthropic account team before you remove Anthropic's access to the bucket. The same caution applies once everything in the bucket is past the retention period.